An application built on the Python Agent SDK that wants to show users why the model declined a request should look first at `result` on the final `ResultMessage`, then fall back to the preceding `AssistantMessage` whenever that field is empty. Such a declined turn is reported with `subtype` set to `"success"` and `is_error` set to `True`. The value that marks it as a declined response is `stop_reason` equal to `"refusal"`.

```python
def refusal_text(message, previous_assistant_message):
    if message.subtype == "success" and message.is_error and message.stop_reason == "refusal":
        return message.result or previous_assistant_message.content
```